**Filling the subject asset's row in the main table**

To complete the main table's row for the asset under study, four kinds of data are needed. Each reported trial needs specific efficacy numbers alongside its population, line of therapy and comparator. Safety is given as incidence rates. Dose, frequency and route of administration come from the approval or from the latest trial. Finally, the stage in the indication and region and the next stated milestone each carry a source. Claude is told to research all of this at Level 1 depth, the most thorough tier, in the Research phase of asset-comps, a skill in Anthropic's anthropics/life-sciences repository.